# Questions administrators ask about usage tag values

These answers cover usage tags (beta) in Claude Desktop on 3P: labels defined in the `usageTags` setting, filled in by users, and used to see what work costs.

**Can I restrict what users enter?**
Yes. Add a `values` list, such as `"values": ["Audit", "Tax"]`, and users pick from it. A tag without `values` accepts any typed text.

**How long can the list be, and must I write it as JSON?**
One tag holds up to 1,000 values, each up to 80 characters. In Claude Desktop 20.10192.0 or later, the in-app configuration window lets you enter them one per line or load a file through **Import CSV**.

**What happens to a value like `Zürich` in a request header?**
When a tag has a `header` field, which sends the value to your model provider, Claude Desktop percent-encodes anything outside printable ASCII. The provider sees `Z%C3%BCrich`. The header's name is limited to 64 letters, digits, hyphens, and underscores, and a tag whose `header` contains another character is ignored. Never name a header that carries a credential.

**Can users correct a wrong value?**
On a chat or session, tags are set under **Tags** in the **+** menu and changed by selecting them in the title bar. The new value takes effect with the user's next message, or a later one if Claude is still working. A Code session's tags can't be changed after it starts.

**Which version do users need?**
The minimum for tags is 18.57950.1. Chat, session, and scheduled task tags, tags on SSH or WSL Code sessions, and `header` need 19.28495.1, and earlier versions ignore `header` and `chatsAndSessions`.